The default family intake in the client-intake skill of Anthropic's legal-clinic plugin, used when a law school clinic has no template for family matters, covers five topics. They are the relationship and what is at issue (custody, support, divorce or protection); the children's ages and current arrangement; safety; existing court orders; and any scheduled hearings. The safety item asks about violence, threats or fear and is marked to be handled carefully, with a pointer to the skill's cross-area flags, which catch issues outside the routed practice area.